`offline_access` is the scope in signing in with Claude (beta) that gives an app a refresh token. The token represents the other scopes that the app requested. Before asking for it, the developer turns on **Offline access** on the app's **Permissions** tab. A newly created sign-in app starts with three scopes turned on: `openid`, `email` and `profile`.